**Where did the tool runner's client-side compaction go?**

*An older project of mine relied on the client-side compaction option in the Claude Python SDK's tool runner. After upgrading I can't find it. Did I miss a rename?*

It was removed. The beta tool runner's old client-side compaction option is gone from the Python SDK as of 1.0.0, and from the TypeScript and Ruby releases that send API version `2026-10-21`.

The runner still supports compaction in two ways. Server-side compaction uses the beta `compact-2026-01-12` with a `compact_20260112` edit in `context_management`. Alternatively, compact when you choose with `compact_before_next_turn()` (`anthropic` 1.7.0 and later) or `compactBeforeNextTurn()` (`@anthropic-ai/sdk` 0.127.0 and later), which need the beta `compact-2026-09-04` on a supported model and platform.